If managed settings gain `allowedMcpServers` partway through a Claude Code session, a tool that a person's plugin registered earlier disappears from the pool and comes back once that list is gone. All such tools are also omitted when no policy can be read or the checking hook fails. Tools of built-ins and organization plugins remain, and servers a person configured are not touched. The rule has a gap: an organization's own hook that writes the entry anew without `registeredBy`, or refuses the listing, exempts the tool. The sec-default mod applies this at `tool.list` by re-judging registered tools against its `tool.register` rule.